**`src/eval-runner.ts`, `src/graders.ts` and `src/graders/...`**

These three paths make up the eval code described in the CLAUDE.md of the Eval-Driven Agent Development workshop in anthropics/cwc-workshops. `src/eval-runner.ts` is the eval runner, and it should not be modified during the workshop. `src/graders.ts` is where the eval graders live and where new ones are added on request. `src/graders/...` contains solution graders, which Claude is told not to import unless asked. Claude may be asked at some point to import these predefined graders so that everyone is on the same base.